**`(deferred)` and `(loaded on-demand)` labels in `/context` under `ENABLE_TOOL_SEARCH=auto`**

In Claude Code, the `/context` command can mark MCP tools `(deferred)` or `(loaded on-demand)` even when their definitions total less than the `auto` threshold, which is 10% of the context window unless `auto:N` sets another percentage. The labels mean that tool search, the feature that loads MCP tools on demand, was already on in this conversation and stayed on. The total can fall afterward, for example while MCP servers reconnect after a session is resumed. Nothing needs fixing: Claude loads each labeled tool when a task needs it.